An Owner on Claude Enterprise might be tempted to add an AWS KMS key to the company's main organization just to see what happens. The effects would reach all users, since some features turn off or change once the key is added, and the key could never be taken out or exchanged afterward. To experiment with customer-managed encryption keys (CMEK) first, do it in a separate organization.